**Writing an on-call runbook. For "Claude responses look different, model ID unchanged," I listed "weights were swapped" as suspect number one. Agree?**

I'd replace it. Anthropic keeps the weights fixed for a given Claude model ID, and an updated version ships under a new ID. When a previously stable ID such as `claude-sonnet-5` shows unexpected behavioral differences, the most likely cause is an update to serving infrastructure, meaning components around the model like the request router, safety classifiers and sampling logic. Such updates occasionally lead to minor observable differences.

Add a check that the service sends a real model ID. A Claude API alias for a Claude 4.5 model, such as `claude-haiku-4-5`, points to the most recent dated snapshot for its minor version and isn't covered by the stability guarantee.